**Q: Purview label blocking in Claude Enterprise: on automatically? If not, who enables it, and where?**

It is off by default. On the Claude Enterprise plan, an Owner turns on sensitivity label blocking under Organization settings > Data and privacy > Blocked sensitivity labels. The feature lets the organization choose Microsoft Purview sensitivity labels so that Claude, on a best-effort basis, won't read files and email carrying them in the Microsoft 365 connector, or in Claude for Word, Excel, PowerPoint, and Outlook when members sign in with an account in the Claude organization. Some organizations can't use the setting, including those that have enabled HIPAA.